A subtitle-editing service keeps one config flag called "fast replies" that disables Claude's thinking. The team is moving to a different Claude model and changing effort, the setting for how many tokens the model spends, and assumes the flag will carry over.

It may not. Whether thinking can be turned off, or only up-front thinking turned off, depends on both the model and the effort level. Some Claude models accept such a setting at some effort levels, and others reject it. The pair to verify is the `thinking` setting that the code sends together with the effort level, for each model the service calls.

A further exception matters if the service raises effort only on hard turns of a conversation. That is per-message effort, and the thinking-off settings may not combine with it; Anthropic's page on per-message effort says which do. Where a setting is accepted, its quality cost still needs checking on the eval.